A marathon-coaching chat carries months of training talk, and its requests tell the Claude API to discard old reasoning. For simple pace lookups, the developer drops the `thinking` field on Claude Opus 4.7. Exactly those lookups come back with a 400 error.

The discard instruction is thinking block clearing, configured in `context_management`, and it returns a 400 error whenever thinking is off. On Claude Opus 4.7, omitting `thinking` means off, as it does on Claude Opus 4.8, Opus 4.6, Sonnet 4.6, Opus 4.5 and Haiku 4.5.

Either half of the mismatch can be changed. The lookups can go out without thinking block clearing, or they can turn thinking on, leaving Claude to determine whether and how much to think:

```json
{"model": "claude-opus-4-7", "thinking": {"type": "adaptive"}}
```